# Diagnostic Guide: What Each Message in the Hello World Zoom App Means

The Hello World Zoom App in the partner-built Zoom plugin for Claude reports its state through short messages. Each one traces back to a specific condition in the code.

**"Invalid state" with status 403.** The `/auth` OAuth callback found that the `state` value returned by Zoom differs from the one stored in the session. The token exchange is skipped. Had the values matched, the server would have POSTed `grant_type=authorization_code`, `code`, `redirect_uri` and `code_verifier` to `https://zoom.us/oauth/token`, with a Basic header built from the base64-encoded `client_id:client_secret`.

```javascript
if (state !== req.session.state) {
  return res.status(403).send('Invalid state');
}
```

**"Not running inside Zoom client."** An error was caught while the Zoom Apps SDK was being initialized. The app treats this as running outside Zoom and offers a link to `/install`.

**"SDK timed out."** Three seconds passed after the page loaded and the content area still read "Loading...". This fallback also links to `/install`.

**"Open this app during a meeting for full features."** The SDK started, but `runningContext`, the field that reports where the app runs, was neither `'inMeeting'` nor `'inWebinar'`.

**Meeting and user details with a Share App button.** The context is `'inMeeting'` or `'inWebinar'`. Only in that case does the app call `sdk.getMeetingContext()`, showing `meetingTopic` or falling back to `meetingID`, and `sdk.getUserContext()`, showing `screenName` and `role`. The button calls `sdk.shareApp()`.